A retired electrician, Tom, is about to type his password so that an AI agent can sign in to a booking site for him. He pauses over one question: could the assistant remember the password or repeat it later?

Anthropic designed the sign-in form in Claude Duet, its agent that works on a user's behalf, so that the model doesn't see the password and can't save or repeat it. The form sits inside the Claude app. When Tom types into it, the password is encrypted on his device with a single-use key. That key exists only on Anthropic's secure cloud browser machine, and only for that one use. The form passes the encrypted password unopened to the browser, and the browser types it into the site.